An outreach coordinator has spent months emailing small medical practices and hears back from very few. He suspects that the message is fine and that busy offices simply prefer to be reached another way.

Curative's experience points to the channel. The company sells health insurance to employers and built Gwen, an agent running mostly on Claude Opus, to take provider contracts from first outreach to signature. Curative reported that giving Gwen a fax tool, added on July 24, 2026, more than doubled its win rate. Many providers now handwrite on a printed fax and fax it back.

CTO Isaac Turner explained the reason: "It's meeting people where they are. Yes, they have email, but really they're comfortable in fax." Curative's stated lesson is to meet people on their channel, which for these providers meant equipping the agent to send faxes as well as email.